**I measured our upstream's slowest first response and set `API_TIMEOUT_MS` just above it. Is that enough for Claude Code users on a Claude apps gateway?**

Probably not, because the upstream's time is only the base. Add two more waits on top of it. The first is the wait for a free slot: by default each gateway replica sends at most 256 requests upstream at once, and a request that arrives at the limit queues inside the gateway. The second is the time spent waiting on an upstream that is down before the gateway fails over to the next one. Separately, check your non-streaming requests, since `API_TIMEOUT_MS` also has to stay above the longest of those. A value that is too low can end a turn with `Request timed out`.